Choosing where copies of a workspace's transcripts and cases (Anthropic's safety findings about those transcripts) end up comes down to three optional nested attributes when the workspace is managed with the Anthropic Terraform provider. They are named `external`, `internal` and `none`, and they sit under `transcripts_storage`, inside the `inference_data_privacy` attribute of the `anthropic_beta_workspace` resource. If `transcripts_storage` is left out of the configuration, a new workspace gets `internal`, while an existing workspace keeps whatever value it already has.